**Margin comments on a proposal for a PHP summarization service**

The proposal describes a PHP SDK service on Claude Models on Google Cloud (Google managed). It uses prompt caching for long inputs and the Resumable Messages beta (header `resumption-2026-10-08`), which returns a resumption token so that a follow-up request can continue a stopped turn.

> "Start with a small `maxTokens` and double it on each resuming request."

Changing this value between requests is generally permitted, but not in this combination. With prompt caching on the Google managed offering, there are two ways to comply. One is to place `messages` before `resumption` and before all other top-level fields that change in the turn. The other, meant for the Python, Go, Java, and PHP SDKs, is to hold `max_tokens` steady from the first request to the last. PHP takes the second way, so choose one `maxTokens` value per turn and reuse it.

> "The shared config will call the setting `max_tokens` for our Java and Go ports."

A neutral config key is fine, but document the mapping: `maxTokens` in PHP, `.maxTokens()` in Java, and `MaxTokens` in Go. Both ports must keep it fixed for the turn as well. C# also writes `MaxTokens`, yet a C# port would order the fields, because it is outside the four SDKs.

> "For short chats we will switch Resumable Messages off and use message threads."

Please remove this branch. Threads are unavailable on this platform whether the beta is on or off, so the toggle gains nothing, and the design should not depend on threads at all.